A ramp limit moves down as well as up. On the Claude API, this cap on the growth of an organization's token usage for a model comes back down after a period of lower usage. The decline has a floor, called the starting amount. The ramp limit never falls below the starting amount, even for a model that the organization hasn't used recently.